**How an MCP server gets input from the client**

In version `2026-07-28` of the Model Context Protocol (MCP), the client is the side that sends requests and the server is the side that answers them. A server sometimes needs input from the client anyway, and the mechanism for asking is called the Multi Round-Trip Requests pattern. For a message that needs no reply at all, MCP provides a different form: the notification.